**Q: 403 from the Claude Office add-in on Azure AI Foundry. Where do I look?**

Azure AI Foundry is the former name of Microsoft Foundry, and a 403 Forbidden there means the credential is valid but lacks the right permissions. When the Claude for M365 add-ins call your Foundry resource directly, check the resource's networking rules, or confirm that the API key belongs to the right resource.

If your deployment uses keyless sign-in, where each person authenticates with their own Microsoft Entra ID token in place of the resource key, confirm the role assignment: the affected user must hold the Cognitive Services User role on the Foundry resource.